**Q: My manager wants a time estimate for trying Binder Gauntlet, from setup through a real campaign. What should I budget?**

Anthropic's guide to the `binder-gauntlet` skill gives estimates for each stage. Tool installation happens once, is done by your compute administrator and takes half a day to a day. A first run on the public sample target takes about an hour of session time on one local GPU, or nearer two on a cluster, where each step waits to schedule. The controls and the held-out check use about one GPU-hour in total, within that session time.

Add two to three hours for your own reading, scoring and hand checks. For a serious run on your own target, the estimate is a working day of session time and a day of review.